The remote MCP server examples shown in Anthropic's Claude Platform documentation are built to work with the Claude API, and each one is a third-party service. A remote MCP server gives remote access to services and tools through the MCP protocol. For the listed examples, Anthropic is not the owner or the operator, and it gives them no endorsement. Users choosing among them should connect only to the ones they trust and should review each server's security practices and terms first.